**Delete a Message Batch (Claude API)**

Delete a Message Batch is the Claude API endpoint that deletes a Message Batch, meaning a batch of Message creation requests. It uses the `DELETE` method, and the `message_batch_id` segment of the path identifies the batch:

```
DELETE /v1/messages/batches/{message_batch_id}
```

The Retrieve a Message Batch endpoint has the same path but uses `GET`, so the HTTP method is what distinguishes deleting a batch from retrieving it.